# Walkthrough: a Python module for starting a Claude sign-in without an SDK

Since no SDK covers `auth.claude.com`, Python code for Sign in with Claude (beta) talks to it over HTTP. Install `httpx` for the requests and `authlib` for its PKCE (Proof Key for Code Exchange) helper, `create_s256_code_challenge`.

```python
import os
import secrets
from pathlib import Path
from urllib.parse import urlencode

from authlib.oauth2.rfc7636 import create_s256_code_challenge

AUTH = "https://auth.claude.com"
CLIENT_ID = "clid_01ABcDeFgHiJkLmNoPqRsTuV"
REDIRECT_URI = "https://app.example.com/claude/callback"


def client_assertion() -> str:
    return Path(os.environ["CLIENT_ASSERTION_FILE"]).read_text().strip()


def authorization_request() -> dict:
    state = secrets.token_urlsafe(32)
    nonce = secrets.token_urlsafe(32)
    code_verifier = secrets.token_urlsafe(64)
    query = urlencode(
        {
            "response_type": "code",
            "client_id": CLIENT_ID,
            "redirect_uri": REDIRECT_URI,
            "scope": "openid email",
            "state": state,
            "nonce": nonce,
            "code_challenge": create_s256_code_challenge(code_verifier),
            "code_challenge_method": "S256",
        }
    )
    return {
        "state": state,
        "nonce": nonce,
        "code_verifier": code_verifier,
        "authorize_url": f"{AUTH}/oauth/authorize?{query}",
    }
```

The two functions run at different moments, and neither result should be computed once and reused.

`authorization_request()` runs on each click of the sign-in button. Store what it returns in the user's session, then answer the click with a 302 to `authorize_url`. The browser lands on the authorization endpoint, where the user signs in to Claude and approves the app. Notice that `code_verifier` appears in the returned dictionary but not in the query.

`client_assertion()` runs whenever the back end has to authenticate, such as in the later exchange of the code for an ID token. A client assertion is a short-lived JWT from your identity provider, and `CLIENT_ASSERTION_FILE` holds the path to the file containing it. That file rotates, which is why the function opens it again on every call. A public client has no assertion and leaves this function out.